# Choosing among the worker, the session tool runner and the poller

A managed agent can have its tools executed on your own machine through a self-hosted environment. The environment hands out work items, and your process claims them and runs the tool calls. The Anthropic Python SDK offers three pieces for this job under `client.beta`. All three are async only, so they are used with `AsyncAnthropic`.

| Your situation | Use |
|---|---|
| You want one object to do the whole job | `client.beta.environments.work.worker(...)` |
| Another process already claimed the item | `worker.handle_item(...)` |
| You want to see each tool call, or wire up the workdir and poller yourself | `client.beta.sessions.events.tool_runner(...)` |
| You only want to claim work items | `client.beta.environments.work.poller(...)` |

**The worker** is an `EnvironmentWorker`. It polls the environment for work. For every session it prepares the workdir and skills, runs your tools, and keeps the work item alive until the session finishes.

**`handle_item`** gives the same treatment to a single item that is already claimed. A typical case is an `ant beta:worker poll --on-work` script that starts a fresh process for the item. That command sets `ANTHROPIC_WORK_ID`, `ANTHROPIC_ENVIRONMENT_ID`, `ANTHROPIC_SESSION_ID` and `ANTHROPIC_ENVIRONMENT_KEY`, and `handle_item()` reads them when it is called without arguments:

```python
await client.beta.environments.work.worker(workdir="/workspace", tools=tools).handle_item()
```

**The session tool runner** finds the matching tool for each call that the session is waiting on, runs it, posts the result, and yields a `DispatchedToolCall`. This visibility comes with a gap: the runner sends no heartbeats for the work item, whereas the worker does.

**The poller** does the least. It claims work items and yields each one, and what happens to an item afterwards is up to your code.